**Q: I tried wiping a Claude Tag channel's configuration while keeping its memory and got `runner_pool_restricted`. What's the right sequence?**

Resend the request without the environment setting. In the Claude Tag API (beta, Claude Enterprise organizations only), you reset a channel and keep its sessions and memory like this:

1. Clear each setting except a reply mode, which can't be cleared.
2. If the request returns `runner_pool_restricted`, send it again with the environment setting left out.
3. If you also want the channel's own Claude Tag Bundle attachments gone, detach each Bundle. Clearing settings doesn't do that.

After the reset, the channel inherits whether Claude is on, so check what applies in the channel if that matters to you.